While rushing a fix on a remote staging machine, a backend developer named Tomás granted permanent permission to a deployment tool that his company supplies. Now Claude runs it in new sessions on that machine without asking, and he wants the prompt back.

Claude Desktop on 3P has a list for this. In version 20.10192.0 or later, the app keeps an **Always allow** choice made in a Code session on an SSH host for tools of the organization's managed MCP servers (those in `managedMcpServers`), provided the connection uses the device's OpenSSH client. Users can remove these saved approvals themselves.

Tomás opens **Settings > Code**, finds **Allowed connector tools for SSH**, and removes the approval for the deployment tool. He doesn't need an administrator to change any configuration key.